Getting current Claude API reference material in front of Claude can cost zero steps, one terminal command or a plugin install. Zero steps applies in Claude Code, where the material is bundled. The terminal command pulls from the Anthropic skills repository: `npx skills add https://github.com/anthropics/skills --skill claude-api`. The plugin option uses the `anthropics/skills` marketplace for Claude Code plugins. All three are ways of obtaining the Agent Skill named `claude-api`.